A CRM vendor's sales assistant keeps losing Claude's earlier reasoning partway through conversations. To investigate, a developer exports the message rows from the database through the ORM, rebuilds each request from them, and compares consecutive turns. Everything matches.

The comparison was made on the wrong artifact. Preserved thinking on the Claude API runs a prefix check: when a `thinking` block is sent back, the conversation before it must be unchanged, and the check looks at the request as it was sent. An application that loads messages into its own objects and serializes them again can alter them along the way. A capture rebuilt from ORM or domain objects hides that re-serialization, which is the very thing the check catches.

The developer should record the outgoing requests at the HTTP layer and diagnose from those bodies.